**I'm tracking down when certain things vanished from the Claude API. Was it the 2026 version that killed `data: [DONE]`?**

It went much earlier, in Claude API version `2023-06-01`. That version introduced a new format for streaming server-sent events (SSE) and removed the `data: [DONE]` event as unnecessary.

Two legacy response values disappeared in the same release: `exception` and `truncated`. If you're building a timeline, all three removals belong under `2023-06-01`, the version that came between the initial `2023-01-01` release and `2026-10-21`. Client code that watches for `data: [DONE]`, or that checks responses for `exception` or `truncated`, reflects behavior from before `2023-06-01`.